**Worked example: a load-balanced weather tool before Multi Round-Trip Requests**

Consider a weather tool on a Model Context Protocol (MCP) server that runs as instances A and B behind a stateless load balancer. In the vocabulary of SEP-2322 (Multi Round-Trip Requests, created 2026-02-03) the tool is *ephemeral*: it accumulates no server-side state, and if it needs more information it can start from scratch once that information comes in. Suppose it needs one more detail from the user and asks through an elicitation request, a request from server to client for additional information.

The workflow that SEP-2322 set out to replace ran in five steps:

1. The client sent the tool call, and the load balancer happened to route it to A.
2. A opened an SSE (Server-Sent Events) stream and sent the elicitation request on it.
3. The client sent its elicitation response as a separate request. Routing was independent of step 1, and this time B was chosen.
4. A had to discover, somehow, the response delivered to B.
5. A sent the tool call result on the stream from step 2.

Step 4 is the difficult one. A was holding memory and waiting while B had the data, and bridging the gap demanded some statefulness on the server side. The main answer was a storage layer shared across all instances so that the response could be matched to the ongoing call.

A tool with no state of its own thus ended up needing shared state only because of how the exchange was routed. SEP-2322 optimizes for exactly this situation, on the grounds that the vast majority of MCP tools will be ephemeral and that horizontally scaled, load-balanced deployments are extremely common.